**Q: A customer forwarded us a message from Anthropic saying our app hit 80 percent of something. Is it legit, and what else might they receive?**

That matches a real Linked billing notice. Linked billing is the Claude API beta in which a customer's Claude organization pays for your app's usage, and the spend cap is the monthly dollar limit on what your app can bill that customer. Anthropic emails the customer when spend reaches 80 percent of that cap.

Two other events that prompt an email are the connection being made and the customer unlinking your app. In each of these three cases, the recipients are the organization's members with the Admin or Billing role. These aren't the only triggers: ending the connection from your back end through the API sends one too.